**In Anthropic's PDF form Skill example, what is `./extract_fields.py` relative to?**

It is relative to the folder holding the instruction file. In that Agent Skill, `pdf/forms.md` tells Claude to run its commands from the file's own directory, so `./extract_fields.py` resolves to `pdf/extract_fields.py`.

Two commands are involved. The first checks whether the PDF has fillable form fields:

```bash
python scripts/check_fillable_fields <file.pdf>
```

Its result determines whether Claude follows the instructions under "Fillable fields" or those under "Non-fillable fields". Only when the PDF does have fillable fields comes the second command, again run from the directory of `pdf/forms.md`:

```bash
python ./extract_fields.py <input.pdf> <fields.json>
```